**Can Claude look through my old conversations? I worked out a trip itinerary with it last month and don't want to scroll through everything to find it.**

Yes, if you're on a paid plan. Claude's chat search lets you prompt Claude to search your previous conversations and bring the relevant details into a new chat, so you can simply ask it to find that itinerary. The feature is available on Pro, Max, Ultra, Team, and Enterprise plans, and it works on the web, Claude Desktop, and the Claude Mobile apps.

One exception applies to Enterprise plans: if your organization uses customer-managed encryption keys, you can't search past chats, because the conversation content is encrypted.